Sofia pasted a long config file into the Claude Code prompt, which collapsed it into a `[Pasted text #1 +120 lines]` placeholder, the short tag that stands in for a large paste. She pressed `Ctrl+W` to trim a stray word, went one step too far, and the whole tag disappeared. She assumed she had to hunt down the original and copy it again.

Claude Code removes a placeholder whole when a deletion reaches inside it. That applies to word or line shortcuts such as `Ctrl+W` and `Ctrl+K`, and to vim deletes through an `f` or `t` motion such as `df]`.

Getting it back means pasting the deletion. After a word or line shortcut, Sofia presses `Ctrl+Y`. Had she been in Vim mode and used a vim delete, she would press `p` in NORMAL mode instead.